With a talk tomorrow, an analyst learns that his run has proved a bound and moved on to a stronger one. He would like to stop now and keep the proved bound.

`/math-proof:siege`, in the math-proof plugin for Claude Code, saves it for him. When the judge sub-agent reports "Goal change: raised", the skill copies the file or files holding the earlier goal's proof to `result-so-far.md` in the run directory DIR, overwriting any earlier copy. One file is copied with `cp`; several are joined:

```
cat <files in the order named> > DIR/result-so-far.md
```

The file is only for a user who stops the run there. Nothing later reads it, and `proof.md` remains the deliverable. On a problem that fixes its claim, no raise happens, so the file is never written.